A sparse but accurate practice profile beats one forced into the wrong categories: that is the reason given for letting users with nonstandard practices describe their work freely during privacy-legal setup. Maritime, military justice, tribal court, pro bono panel, academic consulting, amicus-only, public international law and international arbitration practices are the listed examples. Claude writes the profile from the user's own account and marks each template field as filled, adapted or left empty as inapplicable. The instruction sits in the plugin's `cold-start-interview` skill in Anthropic's claude-for-legal GitHub repository.